**Credentials and rate limit of Create Plugin**

Create Plugin (`POST /v1/organizations/plugins`), part of the Plugins API for Claude Enterprise organizations, accepts an Admin API key that has the `write:plugins` scope. Its rate limit is 60 requests per minute per organization. The limit is not reserved for this endpoint: every Plugins API request that creates, changes, or deletes something counts against the same 60 requests.